# How `-p` changes other Claude Code flags

`claude -p "query"` runs Claude Code non-interactively: it answers the query and exits. Several flags interact with `-p`, each in its own way.

For `--continue` (`-c`), `-p` widens the search. An interactive `claude --continue` loads the latest conversation in the current directory, counting finished background sessions and sessions that added the directory through `/add-dir`. Left out are sessions made by `claude -p` or the Agent SDK and those that began with `/loop`. Running `claude -p --continue "query"` includes them.

For `--cloud`, `-p` belongs to the follow-up use. A task description, as in `claude --cloud "Fix the login bug"`, creates a new cloud session. Passing a `session_...` or `cse_...` ID, or a claude.ai/code URL, together with `-p` queues a message into that existing session.

For `--exclude-dynamic-system-prompt-sections`, `-p` is the intended partner in scripted, multi-user workloads:

```bash
claude -p --exclude-dynamic-system-prompt-sections "query"
```

Per-user context, the auto memory location for example, moves into the first user message, so different users and machines running the same task get better prompt-cache reuse. This holds only with the default system prompt, and the flag is ignored alongside `--system-prompt` or `--system-prompt-file`.

For `--dangerously-load-development-channels`, `-p` cancels the flag. It enables channels (MCP server notifications) that are off the approved allowlist, for local development, using `plugin:<name>@<marketplace>` or `server:<name>` entries. Because it asks for confirmation, it takes effect in interactive sessions, and Claude Code ignores it under `-p`.